**`MCP_WEBHOOK_PUBLIC_ADDRESS`: validation and overrides**

`MCP_WEBHOOK_PUBLIC_ADDRESS`, the public base URL of the MCP Inspector's Events webhook receiver, is ignored with a warning when it is not an absolute `http(s)` URL. It is also ignored with a warning when it carries credentials, a query string or a fragment. The web-only flag `--webhook-public-address` wins over the variable, and **Client Settings → Webhook receiver** can change the address for the life of the process.

```bash
mcp-inspector --web --webhook-public-address https://tunnel.example.com
```